**When to use a Claude Code skill instead of a hook**

Skills in Claude Code are request-driven instructions that activate based on what the user is asking. They are the right choice over hooks for knowledge that informs how Claude handles requests and for guidelines that affect Claude's reasoning. Hooks cover other ground, as they fire on events such as file saves or tool calls to run automated operations.